Behind an aquarium-keeping app's text box sits a long system prompt, and the developer figures that since he wrote most of the words Claude reads, he controls the instructions. Hobbyists still type whatever they like into the box.

When an offering is classified as promptable or non-promptable, a step needed before serving customers with Enterprise Frontier Safeguards (EFS) or, on certain models, zero data retention (ZDR), the first question is whether end customers can tell Claude what to do in their own words. Typing their own requests makes the answer yes, even if the product adds a system prompt. The text box therefore has open-ended instructions.

Instructions are limited only when end customers click a button, pick an option, or supply content, and the developer alone writes what Claude is told. The app's "check my water readings" button, which accepts test values, fits that description. Output is then assessed as a second question.